**How to find a decision and a passage with the Vasara plugin for Claude**

Vasara is a Claude marketplace plugin for researching Lithuanian and EU law. Its listing names the tools below without describing them one by one, so the pairings here follow the tool names.

1. **Start from a case number if you have one.** Vasara lets a user look up a court decision by case number, and the tool named for that task is `get-court-case-by-case-number`.

2. **Search by topic if you have no number.** Topic search is another use that the listing names. Three further case-law tools carry "search" in their names: `search-case-law`, `search-specific-court-case-law` and `search-echr-judgments`.

3. **Narrow a long text to the part you need.** The listing says that the plugin can pull specific passages from long documents. Three tools search chunks, meaning pieces of a longer text, and their names differ in how the text is identified:
   - `search-chunks-from-court-case-by-number` works from a court case's number.
   - `search-chunks-from-document-by-id` works from a document's ID.
   - `search-chunks-from-document-by-title` works from a document's title.

4. **Look beyond the courts when the question calls for it.** Vasara can also check guidance from state authorities and municipalities.

A case number appears in two tool names, one that gets the court case and one that searches chunks from it. For other documents, the chunk tools offer a choice between an ID and a title.